**Building a status panel for a coding agent**

A status panel that renders only `text` blocks shows a Claude Opus 5.6 agent's plan and most of its brief updates, but it misses the longer ones, which travel as progress-update `thinking` blocks. The panel's display rule needs one addition: any `thinking` block containing text gets rendered too. Those blocks are empty unless the Claude API request asks for summaries, which is done through the `"display": "updates"` thinking setting, available with the `thinking-display-updates-2026-08-18` beta:

```text
thinking: {"type": "adaptive", "display": "updates"}
```